**How to create a local scheduled task in Claude Code Desktop**

A local scheduled task runs Claude on your own machine on a schedule. You need Claude Desktop 1.1.5368 or later.

1. In the **Code** tab, click **Scheduled** in the sidebar or in the sidebar's **More** menu.
2. Click **New task** or **New** to open the **New scheduled task** dialog. If a menu with **Set up manually** appears, select that option. A menu with **Local** and **Cloud**, or a full page in place of the dialog, leads to a full-page form that these steps don't cover.
3. Enter a **Name**. Desktop turns it into lowercase kebab-case and uses the result as the task's folder name on disk, so no two of your tasks can share a name.
4. In the box below the name, write what Claude should do when the task runs.
5. Skip the **Trigger** card for now, expand **Advanced settings**, and on the **General** tab turn on **Only on this computer**, which runs the task on your machine in a local folder. If the switch is unavailable, clear the repository or the GitHub event or API trigger, since those make it a cloud scheduled task.
6. Select a folder in the **Local folder** row. **Create** is unavailable until you do.
7. Return to the **Trigger** card and select a schedule preset.
8. Pick a permission mode and model in the toolbar of the instructions box. An unchanged permission mode means runs follow your Claude Code settings.
9. Click **Create**. Desktop asks you to trust the folder if you haven't yet, and the task's detail page opens.